**Q: Is "tenant administrator" the role above Primary Owner in Claude for Government? How do I assign it from the Users page?**

Tenant administrator is not an organization role, so the **Users** page is the wrong place to look. In Claude for Government, tenant administrator access is a separate membership at the tenant level, and it is managed on the **Admins** page. The organization roles are only User, Owner and Primary Owner.

A tenant administrator does share two powers with a Primary Owner: granting or removing the Primary Owner role, and changing a Primary Owner's seat tier (the tier that sets model access and usage limits). There is one exception. If your organization manages its own billing account, a tenant administrator cannot make those two changes for it.